# Pull request: switch the order-lookup agent from Claude Opus 5.5 to Claude Fable 5.2

**Summary.** Our evals on Claude Opus 5.5 at higher effort still miss the target on multistep lookups, so this change sets the Claude API model to `claude-fable-5-2`. The organization running this agent uses customer-managed encryption keys, which affects one part of the change.

**Left alone: `thinking` and `tool_choice`.** Claude Fable 5.2 always has adaptive thinking on and doesn't support forced tool use. Coming from Claude Opus 5.5, neither rule is a change. That is also true for moves from Claude Opus 5.6, Claude Fable 5.1, and Claude Mythos 5.1. The request keeps these values:

```json
{
  "model": "claude-fable-5-2",
  "thinking": {"type": "adaptive"},
  "tool_choice": {"type": "auto"}
}
```

**Tool input validation.** In most organizations, schema-valid JSON from Claude Fable 5.2 comes from `tool_choice: {"type": "auto"}` with `strict: true` (strict tool use), or from JSON outputs. Both belong to structured outputs, which aren't available for Claude Fable 5.2 or Claude Mythos 5.2 under customer-managed encryption keys. The request therefore leaves out `strict`, and a new step in our code validates each tool input against its schema before the tool runs.

**Rejected alternative.** One suggestion was to guarantee the lookup call with `{"type": "tool", "name": "..."}`. Claude Fable 5.2 returns a 400 `invalid_request_error` for that value and for `{"type": "any"}`.

**Effort.** The request stays at the API default, `high`. Claude Fable 5.2 supports `low`, `medium`, `high`, `xhigh`, and `max`, and `high` is the recommended starting point because most of the capability gain is already present at that level.

**For reviewers.** Please look closely at how the validation step handles malformed input.